# Token accounting with `MessageDeltaUsage`

In the Claude Messages API, the `MessageDeltaUsage` object reports token use. Its four token counts are all cumulative.

Three of them describe input. `input_tokens` is the number of input tokens used, `cache_creation_input_tokens` is the number of input tokens used to create the cache entry, and `cache_read_input_tokens` is the number of input tokens read from the cache. Each of these three may be null, and each has a minimum of 0. The fourth count, `output_tokens`, gives the output tokens used and is always a number.

Output can be examined more closely through `output_tokens_details`, which holds an `OutputTokensDetails` object or null. It breaks output tokens down by category as a read-only decomposition meant for observability. One thing it can show is how many of the billed output tokens were spent on internal reasoning that may have been summarized before being returned. The breakdown does not replace the total, because `output_tokens` remains the inclusive, authoritative figure used for billing.

Claude's thinking is configured through the `thinking` setting. Under `{"type": "adaptive"}`, Claude decides when and how much to think. Under `{"type": "enabled"}`, known as manual extended thinking, the developer sets a `budget_tokens` of at least 1,024. Thinking tokens count toward the `max_tokens` limit, and the `type` values that are accepted depend on the model.

The last field counts requests instead of tokens. `server_tool_use` is a `ServerToolUsage` object or null, and it gives the number of server tool requests.